A bakery-wholesale ordering system is getting three small tool-running services, since its teams write TypeScript, Python and Go. The platform engineer asks whether one package list will cover all three images.

The SDK helpers for self-hosted Claude Managed Agents, which execute an agent's tools on your infrastructure, share one requirement: `/bin/bash` must exist at exactly that path. `PATH` is not consulted, so a bash installed somewhere else does not count.

Beyond that, the languages diverge. The TypeScript SDK needs Node.js 22+ and expects `unzip` and `tar` on `PATH`. Python and Go extract archives with their standard libraries and do not need those two programs for it.

So the TypeScript image gets bash, `unzip`, `tar` and a recent enough Node.js, while the other two need bash. Any service whose sessions use memory stores additionally needs Linux or macOS with a writable `/mnt/memory`.